An IT administrator at a small publisher keeps a separate Google Cloud credential file for experiments. She wants the Claude desktop demo to sign in with that file and asks whether she is tied to the default login.

She has a choice. The Vertex example in the Anthropic Computer Use Demo (anthropics/claude-quickstarts) authenticates with Google Cloud Application Default Credentials: it runs `gcloud auth application-default login` and mounts `$HOME/.config/gcloud/application_default_credentials.json` into the container. The README adds that you can also set this variable to use an arbitrary credential file:

```
GOOGLE_APPLICATION_CREDENTIALS
```

For details on that variable, the README points to the Google Cloud Authentication documentation at https://cloud.google.com/docs/authentication/application-default-credentials#GAC. Whichever method she picks, the credentials need appropriate permissions to use Claude on Vertex, and the container is started with `API_PROVIDER=vertex`.